`/ship` in Claude Code accepts a base branch as an argument on GitLab, Bitbucket, and Azure DevOps. The base is the branch that the pull request merges into. When you want another base, name it each time you run the command:

```
/ship origin/develop
```

GitHub works differently: to target another base branch there, open the pull request yourself.